**What score a plugin eval case needs in order to pass**

Out of the box, a case in a Claude Code plugin eval must reach a score of `1.0` with the plugin loaded, and `claude plugin eval` exits with code 1 if any case falls short. A team that accepts a lower bar, such as 0.8, can change it: a case then passes when its with-plugin score equals or exceeds that number. The bar is set with `--threshold <0..1>`, as in `--threshold 0.8`, on Claude Code v2.1.269 or later.